The owner of a craft brewery tells his attorney, "I just want them dealt with," about a rival using his label and a lookalike web address. The attorney needs him to say what outcome he wants.

Step 4 of send mode in the cease-desist skill, part of Anthropic's ip-legal plugin in the claude-for-legal repository, asks what the client actually wants and lists the remedies:

- **Stop**: cease the infringing use.
- **Account**: report sales, profits and volumes as a damages baseline.
- **Destroy**: destroy or recall infringing inventory.
- **Damages**: a monetary settlement.
- **Transfer / assign**: transfer the domain, hand over the account, or assign the accused mark or copyright.
- **Public correction**: take down offending content or make a public statement.
- **Confirm in writing**: a compliance undertaking by a date.

The brewer picks the actual remedies, kept proportionate to the harm.